**Q: A colleague told me I can try out the Productive connector for Claude without it changing our real projects and invoices. True?**

Your colleague is right. Productive's listing on the Claude marketplace says: "A separate Sandbox server is available for testing without touching live data." The distinction matters because the listing says that Claude otherwise works with your live Productive data, and the connector can make changes there, such as creating invoices, updating tasks, and deleting time entries, pages and comments. The Sandbox server is the option Productive offers for testing the connector apart from that live data.